So that attendees could follow talks in either English or Japanese, live simultaneous interpretation was offered in both directions for the whole of the event. English was the main language of the sessions and the language of office hours, while some sessions were given in Japanese and flagged as such on the agenda. These were the language arrangements at Code w/ Claude 2026 Tokyo.